**How do we take Microsoft 365 out of Claude for the entire organization, and can we reverse that later?**

On a Team or Enterprise plan, go to **Organization settings > Connectors** in Claude and open the menu in the **Microsoft 365** row. Select the option that removes the connector, which has a name such as **Remove from your team** or **Remove from your organization**, and confirm. That removes the Microsoft 365 connector for everyone in the organization. You can bring it back by adding the connector again from the same **Connectors** page. After you do, check your tool limits, the **Always allow**, **Always ask**, or **Blocked** setting on each tool.